**Textbook passage: how model status affects a Claude API request**

A request that works on one Claude model can fail on another, and two properties explain many such cases: whether the model is still in service, and whether it supports the request's shape.

Service status depends on the platform. Once a model is retired on a platform, all requests to it there fail. On Anthropic-operated platforms, Claude Sonnet 4.5 is retired and Claude Opus 4.5 is deprecated. Partner-operated platforms set their own retirement schedules, so a model's status has to be checked for the platform in use.

Prefill support depends on the model. A prefill is an `assistant` message placed at the end of `messages` so that Claude continues it. The Messages API accepts one for Claude 4.5 and earlier models that aren't retired on the platform. For all other models it returns a 400 error.

These properties interact during a migration. The recommended replacements for Claude Opus 4.5 and for Claude Sonnet 4.5 don't accept a prefill, so swapping the model ID isn't enough for code that depends on one. The request must end with a `user` message and use an alternative. Structured outputs cover JSON that follows a schema, and a system prompt can describe another format or ask for a direct answer.

New work usually starts on Claude Opus 5.6 (`claude-opus-5-6`), the recommended default for most tasks, complex agentic coding included. It follows Claude Opus 5.5 (`claude-opus-5-5`). Both fall outside the Claude 4.5 and earlier group, so both answer a prefill with a 400 error. Opus 5.6 also requires 30-day data retention, although some organizations qualify to use it with zero data retention (ZDR).